**Tableau plugin for Claude: which tools work on data sources?**

Four tools in the Tableau plugin for Claude have data sources in their names:

- list-datasources
- delete-datasource
- query-datasource
- get-datasource-metadata

Going by the names, they cover listing data sources, deleting one, querying one and getting its metadata. Watch the spelling if you refer to them: "datasource" is written as a single word in each name, and only list-datasources uses the plural form. The presence of delete-datasource means the set includes a deletion tool alongside the list, query and get tools. The plugin is made by Tableau and appears in the Claude marketplace.